**Q: Two of our staff share one computer login but have separate Claude accounts. Their Claude Desktop chats stay separate because the accounts differ, don't they?**

They don't. In an Enterprise Admin Console deployment, Claude Desktop organizes conversation history by computer login and organization, not by Claude account. Two members of your organization working under the same computer login will see each other's conversations, even though each signs in with a different Claude account.

Choosing **Log out** won't fix this, because logging out leaves the history in place. The way to keep the conversations apart is to give every user a computer login of their own.